Two methods exist for giving an API key to Anthropic's computer-use-best-practices quickstart (anthropics/claude-quickstarts). The file-based method copies the example file to `.env` at the repo root, where the key is then added by editing:

```bash
cp .env.example .env
```

The shell-based method skips the file and exports the key directly:

```bash
export ANTHROPIC_API_KEY=...
```

In both cases the key is set under the name `ANTHROPIC_API_KEY`.